Agility CMS is, in the words of its Claude marketplace listing, "a headless content management system built for teams that want marketers in control and developers unblocked." That description is the listing's own claim about the product and its intended audience. The same page on claude.com presents an MCP server that connects AI assistants to a user's Agility instances, and it summarizes the offering as "AI pipelines for developers and marketers."